**I've seen both "lost the connection" and "lost the microphone" while dictating in Claude Code. I assumed they're the same audio glitch. Are they?**

They point to different parts of the system. Claude Code's voice dictation records audio on your machine and streams it to Anthropic's servers for transcription, and each footer message names the side that failed during a tap-mode recording.

- `dictation stopped: lost the connection` concerns the link to the transcription service. The connection closed, or it failed and couldn't be opened again.
- `dictation stopped: lost the microphone` concerns the program that records your microphone, such as SoX or `arecord`. That program exited or was unable to start.

With either message, the words transcribed so far remain in the prompt without being sent.